**Layered HTTP code behind a Claude API client**

Tracing wrappers, authentication flows and hooks often sit several layers beneath the object passed to `Anthropic(...)`. In an upgrade to the `anthropic` Python SDK 1.x, each layer needs attention: the `BaseTransport` subclass, the `HTTPTransport()` it forwards requests to, any `Auth` flow, and the type annotations on `event_hooks` functions. If the inner transport is missed, the SDK receives `httpx.Response` objects from the old library. All of this project-owned middleware gets re-based onto the SDK's new HTTP library, `httpx2`.